Clients of an interior design service return to the same long chat for weeks. When one of them sends a new request, the server may first summarize the old discussion. The developer asks whether those old exchanges eat into the token allowance for the new request.

For task budgets (beta, header `task-budgets-2026-03-13`, on models including `claude-sonnet-5-6`), the budget belongs to one turn, which starts with a user message that has no tool results. Tokens from before the turn do not count, even when a compaction at the start of the turn summarizes them.

Today, that exclusion is limited: it applies only to the budget carried across a server-side compaction. Earlier turns' history that is still in the context continues to count. Old discussion removed by server-side compaction is left out, while old discussion still present draws on the countdown, so `total` should allow for it.